Box's interactive connector for Claude lets a user open a Box file beside the chat and ask Claude to revise it. Before keeping the changes, the user can compare the versions side by side. Anthropic named Box among the tools available in Claude when it announced on November 10, 2026 that partners can embed their apps directly in Claude.